Every browser call that Claude makes in a turn gets an answer, but not every call gets run. If Claude asks for `navigate`, `find` and `get_page_text` in one response and `find` comes back as an error, `get_page_text` never reaches the browser. Your code sends a `tool_result` for it anyway. This behavior is required by the browser use tool, and a hand-written loop over an SDK browser toolset driver (beta, Python and TypeScript) has to implement it without help from the tool runner.